Data retention in a zero data retention (ZDR) organization is configured at the Workspace level in the Claude Console. Turning it on for one Workspace doesn't turn it on for the rest. Unless Anthropic has expressly authorized ZDR use for the organization, each Workspace that will call Covered Models, the models that require 30-day retention such as Claude Fable 5.1, needs retention turned on separately.